Samuel volunteers as the web person for a community choir and has just used Claude to troubleshoot the choir's Zoom rehearsal sign-up page. The trouble seems tied to how the app logs in to Zoom, and he asks which neighboring tools in the same plugin are worth opening next.

The skill he used, `/debug-zoom`, belongs to the partner-built Zoom plugin for Claude in the anthropics/knowledge-work-plugins repository. It lists three related skills:

- `debug-zoom-integration`
- `setup-zoom-oauth`
- `design-mcp-workflow`

For Samuel's login problem, the plugin's README describes `/setup-zoom-oauth` as the workflow to "Choose the auth model, scopes, and redirect flow for a Zoom app." That description matches an authentication issue, so it is the natural one of the three for him to open.